The minimum Rust version of the `anthropic` crate, Anthropic's client library for the Claude API, rises only in a minor release. The new minimum is a compiler at least six months old, and the changelog announces the change three months ahead. A security fix may shorten both periods. Pre-releases are exempt from the policy, which is relevant while the SDK is pre-release software in public beta.